`control`, `action` and `status` are fields of a Security posture activity in the Compliance API Activity Feed. They name the security control, say what happened to its attestation, and give the attestation's value:

```json
"control": "directory_sync_enabled",
"action": "attested",
"status": "accepted_risk"
```

More values exist than these three. A feed handler should pass through any field value that it does not recognize, just as it does for an unknown activity `type`, rather than rejecting the activity.